An engineer is building an assistant for a museum's exhibit team. It should hand research to helper agents, reuse packaged workflows, check with the curator when a choice is unclear and keep a running to-do list. In testing she notices that the to-do list never appears.

The Claude Agent SDK covers all four needs with its built-in orchestration tools. `Agent` spawns subagents, the helper agents she has in mind. `Skill` invokes skills, which are reusable workflows. `AskUserQuestion` puts a question to the user. `TaskCreate` and `TaskUpdate` track tasks.

The missing list may come from a condition on that last pair. Some models don't get the task-tracking tools, and on those models Claude Code provides `TaskCreate` and `TaskUpdate` only when the developer opts in. She should check whether her model is one of them and, if it is, opt in before expecting tracked tasks.